Odile produces a history podcast with a long back catalog stored in S3, none of it transcribed. She asks her developer whether processing the whole pile at once is a normal thing to build.

It is one of the listed cases. The `scribe` skill in the partner-built Zoom plugin for Claude describes batch S3 archive transcription with Zoom Scribe, used when call archives or media libraries already live in S3 and submitted through `POST /aiservices/scribe/jobs`. The skill names four common downstream uses: compliance and audit logging, searchable webinar or podcast archives, bulk transcript backfills, and QA scoring inputs.

Two of those describe Odile's project. Transcribing the old episodes is a bulk transcript backfill, and ingesting the outputs into search gives her a searchable podcast archive.